**`sweep_report.html`**

`sweep_report.html` is the main deliverable of the tau2-bench sweep in Anthropic's eval-audit-and-sweep skill, part of the "Picking the Right Model" workshop. It is self-contained: it holds a data table together with the three plots (tokens, cost and latency) inlined as base64. The skill has Claude point the user at this HTML file. The separate PNGs, `sweep_tokens.png`, `sweep_cost.png` and `sweep_latency.png`, are meant for embedding elsewhere.